A developer's grading script feeds Claude's XML verdicts to a strict parser that expects one particular root element. It breaks whenever a reply opens with a sentence of introduction.

The Claude Cookbook guide "Retrieval augmented generation" extracts only the tag it needs. After calling Claude Sonnet 5.5 (`claude-sonnet-5-5`) as the judge of a generated answer, the Python code searches `response_text`, the text of the reply, with a regular expression:

```python
match = re.search(r"<is_correct>(.*?)</is_correct>", response_text, re.DOTALL)
if match is None:
    raise ValueError("no <is_correct> tag in judge response")
is_correct = match.group(1).strip().lower() == "true"
```

It avoids relying on a fixed root element because the reply may include the opening `<evaluation>` tag or a short preamble. The captured text is trimmed and lowercased, then compared with `"true"`. Any other content inside the tag gives `False`, and a missing tag raises `ValueError`.